**Q: We have our own names for everything at my shop. Will a skill built for me translate all that into standard business jargon?**

It is not supposed to. The `build-agent` skill in Anthropic's Small Business plugin tells Claude to write a new skill in the owner's terms rather than in generic business language. Its example is that if the owner calls something "the carrier file," the skill says carrier file. The reasoning concerns trust: according to `build-agent`, a skill full of unfamiliar vocabulary is one the owner will not trust to run unattended. Whatever names you use while showing or describing the task are the ones the written skill should carry.